**Three MCP servers, three kinds of secret**

An internal-tools developer at a retailer is connecting three MCP servers to Claude Desktop 3P. The inventory server wants an authorization header, the document server uses a confidential OAuth client with a secret, and a server that runs locally reads a token from an environment variable. He can't type these into the Enterprise Admin Console, which refuses to save secrets that it recognizes.

Each secret comes from a script installed on every device, in a folder that only administrators can change. He enters each script's full path in the matching field:

| Secret | Field |
| - | - |
| A header for a managed MCP server | **Headers helper script** |
| An MCP server's confidential OAuth client secret | **Client secret helper script** |
| Environment variables for a local MCP server | **Environment helper script** |

Before writing the scripts, he checks the `managedMcpServers` schema, which describes the output of each MCP script.